A dispatcher at a trucking yard gets a prompt to approve a click on a port's dock-appointment site, takes a phone call, and answers ten minutes later. Meanwhile the slot list has refreshed, and the click books a different time.

The agent runs on the browser toolset, in beta in the Claude Python and TypeScript SDKs, with `claude-opus-5-6`. Its `confirm` callable, the approval function that the SDK calls before a call runs, did its job within a known limit. An approval applies to the page as the most recent state report, the description of the browser's state, showed it. The live page is free to change between that report and the moment the call runs.

Returning `True` therefore records consent to a call against an earlier view. It does not hold the page still, so the product should not promise dispatchers that the page they approved is the page that gets clicked.